**Which headers an MCP client sends over HTTP**

Andre is updating a hand-written client that talks to remote Model Context Protocol (MCP) servers over the Streamable HTTP transport. He needs a list of what his POST requests are missing. He also has a hack to retire: his code copies one tool's region argument into an HTTP header through a special case that only his own server understands.

The 2026-07-28 revision of the MCP specification addressed both points in SEP-2243. First, it made two standard request headers, `Mcp-Method` and `Mcp-Name`, required on Streamable HTTP POST requests. Andre's client has to send them to conform to that revision.

Second, the revision added support for custom headers taken from tool parameters, via `x-mcp-header`. This is the standard mechanism for turning a tool parameter such as his region value into a header, and it replaces his private special case.